**Keeping a channel's Claude Tag settings when moving to Terraform**

Stored settings on an existing Claude Tag channel can be lost if a hand-written Terraform resource omits them. To preserve them, a Claude Enterprise organization using the beta skips writing the resource and finds the channel's Claude Tag identifier, which starts with `slch_`. A Slack ID such as `C0123456789` is the wrong value here. The identifier and the resource address go, one argument per line, in an `import` block:

```hcl
import {
  to = anthropic_beta_claude_tag_slack_channel.incidents
  id = "slch_011CZkZmRt4vNq8sHbYw2KdX"
}
```